Staff at a moving company approve an estimate-writing app, the browser returns to the product, and the server's final call comes back with `unauthorized_client`. The developer had skipped one setting on purpose, reasoning that his server would only ever bill with its own credential.

That setting is the default workspace, the workspace in his organization where requests with a customer's own access token run. Linked billing (beta on Claude Platform) requires one for every new app, even an app that never uses those tokens. Linking ends with the back end exchanging a one-time code for a connection to the customer's organization, and without a default workspace that exchange fails with `unauthorized_client`.

He opens the app's **Client authentication** tab in the Claude Console. With an operator service account saved, he clicks **Choose workspace**, selects one and clicks **Save**.